Priya, a backend developer, switched Claude Code to her company's new Claude Enterprise organization on Monday. `/login` reported no problem, yet on Friday finance found her usage still on the old Claude Console bill.

The likely cause is a leftover Console credential. When moving Claude Code from Claude Console to Claude Enterprise, old credentials silently take precedence over the new login, so `/login` appears to succeed while usage keeps billing to the old Console organization.

Priya should remove these before logging in:

- the `ANTHROPIC_API_KEY` environment variable
- the `ANTHROPIC_AUTH_TOKEN` environment variable
- any `apiKeyHelper` setting

The variables can sit in shell profiles, dotfiles and CI configs. CI credentials are the exception on timing: they stay until a replacement for automation is in place. After the cleanup, she runs `claude`, then `/login`, and confirms the Enterprise organization with `/status`.